**Newer versions exist, but none came from me**

*After a `5xx` on Create a version, I listed versions through Claude Platform's Plugins API. There's one newer than my recorded `latest_version_id`, uploaded by a teammate's key. Wait or resend?*

Resend. When none of the newer versions is yours, the next step is to send the upload again, with backoff between uploads. Your teammate's version does not count, since its `created_by` lacks your key's `api_key_id`. Be aware of the remaining risk: if your first attempt is stored after all, the plugin ends up with two identical versions, and a single version cannot be deleted. Cap the number of tries at a limit you choose, and at that limit stop and contact support with the `request_id`.